For some of Anthropic's startups, Claude Opus 4.6 "changed the game," in Anthropic's words. The company uses that phrase when introducing an on-demand session in which Nico Christie of Shortcut and Olivia Koshy of Hex describe their use of the model in production. The session is the webinar "Building Products on Claude Opus 4.6 — A Customer Success Story with Shortcut and Hex."